**Checking a plugin marketplace without connecting it**

It is possible to learn whether a plugin marketplace would synchronize into claude.ai while leaving it unconnected and unstored. The Claude API offers two ways, chosen by where the marketplace is. For a `.zip` of the marketplace directory, upload it to `POST /v1/organizations/plugin_marketplaces/validate_archive` (Validate Plugin Marketplace Archive). For a marketplace kept in a public GitHub repository, call `POST /v1/organizations/plugin_marketplaces/validate_repository` (Validate Plugin Marketplace Repository).